On-demand compaction (`compact-2026-09-04`) and inline tool definitions (`inline-tools-2026-09-15`) are betas that are not available everywhere on Claude Platform. Where one is absent, the conversation changes it would cover have no append-only form under preserved thinking. Those changes then get the handling they had without the beta: measure the effect and decide, or freeze and replay.